Marta maintains a research assistant that already looks things up online and points to the passages behind its answers. When she heard that Anthropic had released new developer features, she wondered how they related to the ones her assistant already relied on.

Her assistant's abilities correspond to web search and citations, which were existing features of the Anthropic API. On May 22, 2025, Anthropic announced four more capabilities in public beta: the code execution tool, the MCP connector (for remote Model Context Protocol servers), the Files API and extended prompt caching. Anthropic presented them as joining existing features like web search and citations, all part of what it called "a comprehensive toolkit for building AI agents." For Marta, the new capabilities were additions alongside the web search and citations she already used.